Picture a Claude request that runs a server tool and is then refused. The developer resends it to another model with the credit token and pays the cache read price on the tokens that were cached. The server tool that already ran is not reimbursed, and neither is the refusal if it was a billed one. The discount on the retry is fallback credit, a Claude Platform beta, and it leaves those earlier costs unrefunded.